**We already pay for a rule-based scanner, and honestly it's noisy. What is Claude Security supposed to do differently?**

Anthropic's explanation starts with how traditional tools work. They often rely on rule-based pattern matching, which does catch known vulnerability patterns. According to Anthropic, that approach can also produce high false positive rates and miss complex issues. Claude Security is described as reasoning through code the way a security researcher would. Anthropic says it can read Git history, trace data flows, and understand business logic, and that it uses these abilities to find real vulnerabilities and generate real fixes. The comparison is Anthropic's own account of its product.